Access Transparency, the feature that records Anthropic personnel access to covered data, follows different rules when a company offers Enterprise Frontier Safeguards (EFS, in beta) to its customers. Those rules apply only in the organization that carries the customers' traffic. This holds on Claude Platform, Claude Models on Google Cloud (Anthropic managed), and Claude Platform on AWS.